**A dream ran overnight in Claude Managed Agents and nobody was watching. Is the record of what it did gone now that it's over?**

It's still there. A dream (research preview) executes its memory-curation pipeline inside an underlying session, and the dream's `session_id` field points at that session once the dream is `running`. When the dream reaches a terminal state (`completed`, `failed` or `canceled`), the session is archived, not deleted, so the transcript remains available for review.

Next time, you can also follow along live: stream that session's events to see what the dream reads and writes in real time. The field name varies by SDK: `sessionId` in Java, `sessionID` in PHP, and `SessionID` in C# and Go.